A comic-book publisher's ops lead wants a weekly report of how often artists add reference art for Claude, pull down generated files, and throw files away. The developer is about to wrap every call in custom logging.

The Activity Feed of Anthropic's Compliance API records these three Files API operations when they come from the Claude Console, a CLI sign-in or a Developer API key:

| Request | Activity type |
| --- | --- |
| `POST /v1/files` | `platform_file_uploaded` |
| `GET /v1/files/{file_id}/content` | `platform_file_content_downloaded` |
| `DELETE /v1/files/{file_id}` | `platform_file_deleted` |

Counting those activity types produces the report. Two gaps remain. Listing files and retrieving file metadata are not recorded, so a "who browsed the folder" figure needs the app's own logging. Nothing is recorded while the organization's Compliance API is off.